`docker run` with `tar` as its entrypoint copies a session's `/workspace` files in a Docker Compose deployment of self-hosted Claude Managed Agents. It uses the `$project-sandbox` image, mounts the session's volume read-only, and writes `workspace-$session.tar`. A preceding `docker volume inspect` confirms that the volume exists. Take both variable values from the volume's name, `<project>-ws-<session-id>`.

```bash
project=<project>
session=<session-id>
docker volume inspect "$project-ws-$session" >/dev/null &&
docker run --rm --pull never --user 0 --entrypoint tar \
  --mount "type=volume,source=$project-ws-$session,target=/workspace,readonly" \
  "$project-sandbox" -C /workspace -cf - . > "workspace-$session.tar"
```